An observatory's nightly telescope frames land on storage beside the dome, and the mountain's thin uplink can't carry them anywhere else. An astronomer wants an agent to flag blurry exposures.

When data can't leave your network, Claude Managed Agents (beta) offers a self-hosted sandbox. A worker, a program running on the observatory's machines, executes the agent's bash and file tool calls, and the sandbox's files and processes stay on that worker. A cloud environment works differently: the sandbox's files and state reach Anthropic.

The frames can stay put, but tool output doesn't. Whatever a tool returns to the model goes to the Managed Agents service. A script that prints filenames and sharpness scores sends those names and scores, and a command that dumps a file's contents sends the contents.